Birdwatchers ask a field guide app about recent sightings, and the app's agent searches a sightings database many times per conversation. In some sessions the turn finishes with no error, yet the database logs show no query. The agent runs Claude Opus 5 with thinking disabled.

One cause is specific to that setting. With thinking disabled, Claude Opus 5 occasionally writes the tool call into its user-facing text and emits no structured `tool_use` block, which is the form a call needs in order to run. The turn completes normally and the call never executes. Tool-heavy workloads such as search see this most often. In an agentic loop the leaked text remains in the conversation history, so later turns are affected too.

The primary mitigation is to keep thinking enabled and manage token cost with a lower effort level.